A museum's volunteer coordinator asks why Claude replies one way in the events channel and another way in the archives channel. Tomás, who handles the museum's IT, needs to find which layer of configuration governs each.

He uses the `anthropic_beta_claude_tag_slack_channels` data source of the Anthropic Terraform provider, which is in public beta. For every Claude Tag Slack channel it returns, the read-only object `items.sources.reply_mode` tells which settings level the channel's `reply_mode` value comes from. Its nested attributes are the same six that `items.sources.model` has: `default`, `slack_channel`, `slack_default`, `slack_grid_channel`, `slack_parent_channel` and `slack_workspace`.

With `include_inherited = true`, every member of `sources` names the level behind a value, so Tomás lists the workspace and compares the two channels.

```hcl
data "anthropic_beta_claude_tag_slack_channels" "museum" {
  slack_workspace_id = "T0123ABCD"
  include_inherited  = true
}

output "reply_mode_sources" {
  value = data.anthropic_beta_claude_tag_slack_channels.museum.items[*].sources.reply_mode
}
```